**A user removed a chat in claude.ai. What should my sync do with it?**

*My Compliance API sync for Claude Enterprise overwrites the stored record whenever a chat shows up again. Is that safe when the user has deleted it?*

Check `deleted_at` first. When a user deletes a chat in claude.ai, its message content, attached files, tool-generated files and artifacts are deleted along with it, apart from documented exceptions for content that remains after a delete. The chat does not vanish from the Compliance API, though. It is still listed, with `deleted_at` populated and `name` empty, and its messages are returned without their content.

A chat in that state has no content left to fetch, so handle it as a deletion. Treating it as an update would replace your stored record with an empty one.